Turning a list of retrieved documents into an ordered list of IDs takes four operations in Python. Each document is formatted with the tags below, and all of them are joined with newlines:

```
<document>
<document_id>{doc["id"]}</document_id>
<document_content>{doc["content"]}</document_content>
</document>
```

Next, a prompt is built from the user question and those documents. It goes to Claude with a JSON response format, and the reply is parsed so the reordered document IDs can be returned. Claude Academy's Vertex AI course puts these operations in a function declared as `def reranker_fn(docs, query_text, k)`.